File-permission problems can show up later when Claude Code's npm install was run with `sudo`, so the install should be done without that prefix. A developer who prefers npm to the shell script, PowerShell or Homebrew installers needs Node 18 or newer and types the command exactly as shown:

```
npm install -g @anthropic-ai/claude-code
```

The package named in that line, `@anthropic-ai/claude-code`, is the npm distribution of the Claude Code terminal tool.